# Briefing: limits on social studies output from `k12-lesson-differentiation`

**What the skill is.** `k12-lesson-differentiation` is one of four agent skills included with Claude for Teachers, and its code is in the anthropics/k12-teacher-skills repository on GitHub. It turns an existing lesson into below, at and above proficiency versions. For social studies it produces a teacher document, called the differentiation plan, and one student worksheet for each of three groups. The skill's social studies reference sets three kinds of boundary on that output.

**Length.** The differentiation plan may run to 3 pages at most. Each student worksheet is capped at 2 pages, a limit that applies to every worksheet individually.

**Copyright.** Two kinds of material must not be reproduced verbatim: the text of primary sources, and the descriptions that a curriculum gives of its source sets. In their place Claude is told to provide citations and pointers only. Under the same rule, student-facing analysis tasks must be original.

**Scope of the mapping.** Both rules belong to the social studies mapping, the list that says how lesson content is recorded in `differentiation.json`. All paths through the skill write this mapping into that file in step 5a. Beyond that step, the mapping governs two things, namely the content and the page that carries it. Layout is never part of its job.

**What a teacher should expect.** A worksheet written to these rules cites a historical document or points to it without reprinting its words, asks newly written analysis questions about it, and fits within 2 pages.